# Glossary: memory store terms for self-hosted sandboxes

These definitions apply to Claude Managed Agents (beta, header `managed-agents-2026-04-01`) sessions that run on a self-hosted environment.

**Worker.** The process on your infrastructure that claims work items, downloads each attached memory store and syncs the agent's changes back. It is either `ant` CLI 1.33.0 or later, or `EnvironmentWorker` from the Python, TypeScript or Go SDK.

**Mount path.** The directory under `/mnt/memory/` where a store is downloaded once the worker claims a work item. The field is `mount_path`, spelled `mountPath` in Java and PHP and `MountPath` in C# and Go. Cloud sessions use the same directory, and the session's system prompt tells the agent about it. A store called "User Preferences" is found at `/mnt/memory/user-preferences/`.

**Marker file.** A file named `.anthropic-memory-store` inside every store directory, which ties that directory to its store. It must stay where it is, unmodified. If it goes missing or is altered while the directory still holds files, the worker does not sync the directory and does not remove it after finishing with the session.

**Paths outside a store directory.** Any location under `/mnt/memory/` that is not inside a store's directory, such as `/mnt/memory/draft.txt`. These paths are not scratch space. The worker's file tools refuse writes to them, and a file that a shell command places there is never synced to any store.

**Memory versions, redaction and Console access.** Features that self-hosting leaves unchanged. Versions, redaction, and viewing or editing memories in the Claude Console all behave as they do for cloud sessions.

**Memory activity in the event stream.** When the agent reads or writes a memory, the event stream shows it as an ordinary tool event.